To save time, a developer at a property-maintenance company plans to reuse the PHP client behind the tenant chat widget for a new agent that schedules repairs:

```php
use Anthropic\Bedrock\MantleClient;

$client = new MantleClient(awsRegion: 'us-east-1');
```

That client serves Messages API calls on Amazon Bedrock's `bedrock-mantle` endpoint. Claude Managed Agents is available on Amazon Bedrock too, but it has its own endpoint, its own client and setup, and its own permission policy defaults. The developer should follow Anthropic's Claude Managed Agents for Amazon Bedrock guide for all of those.

Feature limits are also separate. The list of features unsupported on `bedrock-mantle` does not cover Managed Agents. What is unavailable for Managed Agents on Amazon Bedrock is a different list, and the repair agent's design has to be checked against that one.